**How the Research Desk grades a filing analyst's deliverables**

The Research Desk is workshop sample code in Anthropic's GitHub repository anthropics/cwc-workshops, and it is not maintained. It builds an equity research desk on Claude Managed Agents, where a head of research dispatches one filing analyst agent per ticker. Each analyst is graded by an outcome rubric, a list of criteria applied to the finished work. The rubric lives in `research-desk/prompts/analyze_rubric.md` under the title "Rubric: filing analysis for {ticker}".

Its opening instruction is "Grade each criterion independently against the deliverables." Five criteria follow: scorecard delivered, numbers are grounded, risk work is comparative, memory note written, and honest uncertainty. Two of them concern artifacts that the analyst must leave behind.

The first artifact is the scorecard, a JSON file holding the analyst's findings. Under "Scorecard delivered", the file `/mnt/session/outputs/scorecard.json` must exist, parse as a single JSON object, and contain every required field with the documented types. Numbers must be numbers, `guidance_tone` and `confidence` must come from the allowed values, and list fields must stay within their caps. The analyst's final reply has to contain the same JSON.

The second artifact is a note in the desk memory, the shared memory store into which analysts write what they learned. Under "Memory note written", a note must exist at the path given in `memory_note_path`. That note has to cover the same filing, and the template's sections must be present in it.